**Breakpoint count and request cost in Claude prompt caching**

Breakpoints in Claude API prompt caching mark where a cached prefix ends, and each one is declared with a `cache_control` parameter:

```json
"cache_control": {"type": "ephemeral"}
```

A single prompt may define up to 4 of them. The markers carry no charge of their own, so their number has no effect on pricing. The bill follows the volume of content: how many tokens are written to the cache, how many are read from it, and how many are sent as regular uncached input.